**Q: My understanding is that crypto-research in the Blockworks plugin for Claude is only for looking up token prices. Is that all it covers?**

No, price is just one of the subjects it is meant for. The crypto-research skill answers crypto questions with Blockworks data, and its description says to use it when the user asks about a crypto asset, protocol, exchange, fund, token unlock or governance proposal. It also applies to questions about market metrics, with price, TVL (total value locked), fees and revenue among the listed examples. A question about a protocol's fees or a governance proposal therefore falls within the intended use of crypto-research, just as a price question does.